An office manager digs up an old presentation in the pre-XML format and a company template file, and wants both updated by a script that swaps the old address for the new one.

The pptx skill in Anthropic's anthropics/skills repository has a rule for each part. A legacy `.ppt` must be converted first:

```bash
python scripts/office/soffice.py --headless --convert-to pptx file.ppt
```

The template is a `.potx`. It unpacks and packs exactly like a `.pptx`, but the output should keep the `.potx` extension.

For the address swap, the choice of XML parser matters. A scripted transform should parse with `defusedxml.minidom`. Round-tripping OOXML, the XML format inside these files, through `xml.etree.ElementTree` rewrites namespace prefixes and corrupts the deck, so that library is the one to avoid.